An IT coordinator at a construction company is writing a checklist for redeploying Windows laptops. After a trial reset of the assistant, he still finds a site manager's project documents in the team's work directory, and he wonders what else he missed.

A reset of Claude Desktop on third-party (3P) leaves both of these behind, and his checklist needs a separate removal step for each:

- **Project files inside an allowed folder**: in Claude Desktop 20.24353.0 or later, the files that users add to a project can be in a `Claude/Projects` folder that the app created inside an allowed folder. The site manager's documents may be in such a folder.
- **Memory dumps that Windows made**: these also stay on the laptop after the reset.

Other data stays too, including Code session transcripts in `~/.claude/projects/`.